Kenji's library-catalog tool naturally returns a plain list of titles. Believing that machine-readable output must be an object, he wraps every list in a dummy key and unwraps it again on the other side.

The wrapper is unnecessary in the Model Context Protocol (MCP), version 2026-07-28. A `CallToolResult`, the server's result for a `tools/call` request, has an optional `structuredContent` field that holds the structured result of the call. Its value can be any JSON value: an object, array, string, number, boolean or null.

One condition applies. If the tool defines an `outputSchema`, the value has to conform to that schema. Kenji can therefore put his array directly in `structuredContent`, provided that any `outputSchema` on the tool describes an array. The `resultType` and `content` fields remain required alongside it, with `content` carrying the unstructured result.